A contractor named Tomás is building an MCP client for a logistics firm. One server he connects to sends a schema that begins with `"$schema": "http://json-schema.org/draft-07/schema#"`, and his validator only understands a newer version. His quick fix was to ignore that line and validate everything the same way.

The Model Context Protocol (MCP) specification 2026-07-28 does not allow that shortcut. Every schema must be valid according to its dialect, meaning the JSON Schema version it declares in `$schema` or, if none is declared, the default 2020-12. Clients and servers must validate schemas against that declared or default dialect.

Tomás has two correct options. He can add draft-07 support and validate the schema as draft-07. If he does not support it, his client must handle the case gracefully by returning an appropriate error indicating that the dialect is not supported.